Expect Claude calls and your everyday `ant` commands to be unavailable from the sign-in that you use for organization webhooks, because its only scope is `org:admin`. An admin of a Claude Console organization keeps that sign-in under its own `ant` CLI profile. After running `unset ANTHROPIC_API_KEY`, sign in and export the short-lived token, repeating one profile name in the two commands, for example `webhooks`:

```bash
ant auth login --profile webhooks --scope "org:admin"
export ANTHROPIC_AUTH_TOKEN=$(ant auth print-credentials --profile webhooks --access-token)
```

The sign-in also makes this profile the active one until you switch back.